A developer inherits a recipe app whose configuration holds Claude model IDs for Amazon Bedrock, some beginning with `global.` and others with `au.` or `jp.`. She needs to know what the difference means before cleaning them up.

The prefix selects the endpoint type on `bedrock-runtime`, and Bedrock has two:

* **Global endpoints** route dynamically for maximum availability. Their prefix is `global`, as in `global.anthropic.claude-opus-4-6-v1`.
* **Regional endpoints** guarantee data routing through specific geographic regions. All other prefixes are regional and named for their geography: `au` is Australia and `jp` is Japan.

Prefixes cannot be swapped blindly, because the endpoint types on offer vary by model. She should check which ones each model takes. A regional request also has to be sent to an AWS region that its prefix covers, such as `ap-southeast-2` for `au.`.